**Delete a Message Batch: the processing condition**

Delete a Message Batch, the Claude API operation at `DELETE /v1/messages/batches/{message_batch_id}`, comes with one precondition: the Message Batch must have finished processing. An in-progress batch is not eligible for deletion as it stands. To delete such a batch, you must cancel it first. Canceling is a separate step that precedes the delete request, so a script that cleans up batches needs to treat running batches differently from finished ones.